Slower responses can follow a cost reduction on the Claude API even when answers stay just as good. A report showing only dollars saved would hide that effect from a team whose users wait on each reply, so elapsed seconds belong next to the money whenever both measures matter. Two levers deserve this attention in particular. One is retrying failures at higher effort, which lengthens the path to a finished task. The other, and the largest contributor of latency, is batch processing, which leaves output quality untouched.